A backend engineer at a logistics firm checks each note his dispatch agent saves at the moment it is written. A reviewer asks what happens if someone edits a note a week later, and he has no answer.

Anthropic's Zero Trust for AI Agents guide recommends validating agent memory integrity "at every retrieval, not just at storage time." Its instructions are specific. Tag each memory element with its source and the conditions under which it was added. Store the cryptographic hashes, which detect unauthorized modification, in tamper-resistant logs separate from the memory content itself.

The guide also says what to do when validation fails: reject the suspect context and alert security teams rather than letting potentially poisoned memories proceed. For the engineer, that means adding a check on every read and a failure path that blocks the note and raises an alert.